A product designer building software for lawyers asks what a legal AI company looks for when it picks a language model. Cecilia Ziniti, Co-founder and CEO of GC AI, a platform for in-house legal teams that uses Claude, stated her company's requirement: "We needed models that could produce clear, structured outputs that lawyers could review quickly and integrate into their work." She tied this to trust, specifically "trust in the process and sources, as well as minimizing hallucination and enabling the lawyers and legal teams in the loop to verify and work at their speed." Hallucination here means a model stating things that are made up. Her criteria, then, were structured output, fast review, reliable sources, and lawyers who stay involved to check the work.